# The AI Governance Currency Watch

The AI Governance plugin (`ai-governance-legal`) in Anthropic's GitHub repository anthropics/claude-for-legal supports in-house AI governance counsel. One of its reference files, `references/currency-watch.md`, is titled "AI Governance Currency Watch" and carries a last-verified date of 2026-05-10. It starts from the premise that AI law moves faster than model training data. The file therefore lists the areas most likely to have moved and says that any effective date, threshold or obligation should be verified against a current source before anyone relies on it.

## Three rules

**On reading.** A skill that opens the file checks the last-verified date before anything else. If that date is more than 90 days old, the file counts as stale. The skill then states when the file was last verified and explains that it is using the entries as a checklist of areas to search, not as a source of current status.

**On citing.** Whenever one of the plugin's skills cites an effective date, threshold or obligation in AI law, it should add this note: "AI law is moving fast — this date/rule may have changed since my training. Verify at [source]. See `references/currency-watch.md` for the live list."

**On maintaining.** The file asks to be updated when a date it lists has passed or a rule it lists has changed. Any change to an entry is to come with a new last-verified date at the top.

The file gives its reason for these precautions: "A stale watch list is worse than no watch list — it looks current while being wrong."